**Q: If I mention an errand to Claude mid-conversation, can the Taskaid connector record it so I can come back to it next week?**

Yes. Taskaid is a personal workspace for tasks and day planning, and once it is connected, Claude can capture tasks as they come up in a conversation. Later, Claude can find those tasks again and update them, and it can keep the plan for the day current. Suppose you say during a chat about a project that you need to book a meeting room. Claude can save that as a Taskaid task, then look it up in a new conversation next week and mark it done once the room is booked.